**A connector that never shows up in a Claude Code cloud session**

If a connector is skipped in a Claude Code cloud or Remote Control session, both at startup and after the list of connectors refreshes, its name is worth checking. On December 21, 2026, version 2.1.354 made these sessions apply the same rule during a list update that they applied at launch. The rule concerns reserved names: a connector called something reserved, with `workspace` as one example, is left out until it is given another name.